**What exactly is an "MCP server"? I keep seeing the term and can't tell if it's a machine or a piece of software.**

It's software. In the Model Context Protocol (MCP), a server is a program that exposes specific capabilities to AI applications, and it does so through standardized protocol interfaces. Servers are usually named after the system they open up. A file system server provides document access, a database server handles data queries, a GitHub server covers code management, a Slack server supports team communication, and a calendar server deals with scheduling. Those five are common examples of what an AI application can reach through MCP.